# Inflated token totals from Claude API traces

A token-spend chart built by adding up usage from every OpenTelemetry span of Claude API traffic will come out too high. A Messages API request is represented by multiple spans, such as a client span from the Anthropic SDK, a server span from the API, and model request spans. The overcount comes from repeated token usage: each request reports it on several of its spans.